**An attach that also changes a workspace's arrangement**

For some workspaces, an Admin API attach of your own bucket does more than set a storage location: it moves the workspace onto Enterprise Frontier Safeguards (EFS), which is in beta. Should the failure `message` say that the workspace can't move to your own storage, the fallback is a newly created workspace with the bucket attached from the start. Claude Console users on Claude Platform on AWS begin with a new workspace and pick the **Enterprise Frontier Safeguards** card and bucket at creation. All of this concerns Legacy Zero Data Retention (ZDR).